**Q: We're stuck on PostgreSQL 12, and my notes say the Claude apps gateway needs 14. Are we locked out? Also, can someone reject a sign-in they don't want to approve?**

Your notes are out of date. Claude Code 2.1.290, released October 5, 2026, lowered the Claude apps gateway's minimum supported PostgreSQL version from 14 to 11, which puts version 12 above the minimum.

The same release answered your second question by adding a Deny button to the gateway's sign-in approval page. Pressing Deny ends the pending sign-in, and the terminal that was waiting on it stops within seconds.